A honeypot-review assistant keeps investigations in its own data model and converts them into a `messages` array for each request. The converter trims whitespace, skips entries with no text and re-sorts turns. The team is about to adopt Claude Mythos 5.2.

Those conveniences conflict with how Claude Mythos 5.2 treats `thinking` blocks. Each one has to go back unchanged on every turn, empty ones included. The history should be append-only, because editing earlier turns invalidates the thinking blocks after the edit. Appending also keeps the prompt cache warm.

Since the code builds `messages` itself, test it: run a session against `claude-mythos-5-2` with the `thinking-binding-controls-2026-08-01` beta header and `prefix_mismatch_behavior: "drop_block"`, and log `input_transformations`. Fix the converter until no `prefix_binding_mismatch` entry remains.